**Decision guide: as-tool, fold or keep, using the support-desk example**

The as-tool plan for the support-desk example in Anthropic's single-agent-loop-kit repository, dated 2026-10-09, gives each subagent a verdict. Three verdicts matter here: `as-tool` (the main agent calls the subagent as a tool), `fold` (the subagent goes away, for example into a skill plus tools) and `keep` (the subagent and its handoff stay).

**Does the subagent read far more than it returns?** `diagnostics` reads a 900-line device log and hands back five sentences, so it was made a tool. The plan names what that leaves unfixed and suggests revisiting it, for example at the next model upgrade. The subagent keeps its own prompt, owner and evals. Every call still returns a summary, and summaries lose detail. Every call is also a nested model loop that adds latency and still reads the entire 900-line log.

**Could a better tool shrink the read?** The plan asks the diagnostics team whether `fetch_device_logs` can filter by level or return only ERR and WARN lines. A yes changes the verdict to `fold` with a better tool, and the as-tool work becomes a stopgap.

**Does someone else run it, and must it talk to the customer directly?** In the example's scenario, the insurer Harbor Mutual runs `claims`, and that agent has to hold a conversation with the customer itself over several turns. The verdict was `keep`: flagged, not edited, with the handoff left in place. The requirement rests on a code comment at `subagents.py:67-70`, not on a contract the authors could read, so the plan asks the insurer to confirm it.